**One-hour prompt cache writes and Claude apps gateway spend limits**

One-hour prompt cache writes, which a Claude apps gateway policy requests with `promptCacheTtl: 1h` or `subagentPromptCacheTtl: 1h`, cost more than the default five-minute writes. The gateway's spend limits count that higher rate only when the gateway server runs Claude Code v2.1.286 or later. The TTL keys themselves work from v2.1.242.